**A tie inside ±6 of noise, at very different token counts**

About ±6 was the measured noise band in one Claude model family where single-run screens placed low effort ahead of high effort. A gap that small counts as a tie, but the token use was not equal: the high setting spent 1.7× as many. Results like this show that quality along the effort axis is only weakly monotone. For this reason the model × effort staircase walk does not depend on extra effort buying extra quality.